**How to lay out the cash flow statement in the initiating-coverage skill**

These steps follow Step 5 (Build Cash Flow Statement) of Task 2, Financial Modeling, in the initiating-coverage skill, which belongs to the equity-research plugin in Anthropic's financial-services repository.

1. **Set up nine yearly columns.** Label four of them as actuals (2021A, 2022A, 2023A, 2024A) and five as estimates (2025E through 2029E). These match the headings on the skill's expense and income statement templates.
2. **Open operating activities with net income.** Beneath it, list three adjustments: depreciation & amortization, stock-based compensation and other non-cash items.
3. **Add the changes in working capital.** The template abbreviates this heading as "Changes in WC" and gives it four rows: accounts receivable, inventory, accounts payable and other working capital. The subtotal is Cash from Operations.
4. **List investing activities.** Enter capital expenditures, acquisitions and other investing, then total them as Cash from Investing.
5. **Insert Free Cash Flow next.** The template puts it immediately below Cash from Investing, with an FCF Margin % row under it, ahead of any financing line.
6. **List financing activities.** The five rows are debt issuance, debt repayment, equity issuance, dividends paid and other financing, followed by Cash from Financing.
7. **Close with the cash balance.** The last three rows are net change in cash, beginning cash and ending cash.

The subtotals therefore appear in this order:

```
Cash from Operations
Cash from Investing
FREE CASH FLOW
  FCF Margin %
Cash from Financing
NET CHANGE IN CASH
Beginning Cash
Ending Cash
```